**`klaviyo-deliverability`**

`klaviyo-deliverability` is the skill in the Klaviyo Skills – Automations.app plugin for Claude that diagnoses changes in Klaviyo email delivery and engagement. The plugin's marketplace listing names the evidence it uses: redacted reports, branded sending-domain status, and suppression and complaint signals. It is one of 12 Klaviyo skills bundled in the plugin.